An engineer debugging a quote in the desk_agent eval from the latency cookbook in Anthropic's claude-cookbooks repository has an estimate billing 8 refinish hours and $600 of paint and materials, with two refinish panels surviving. He needs the payable figures.

Step 9.4 of the fictional Acme Insurance manual caps refinish hours at 1.5 for each Appendix A refinish panel that survives the area and duplicate checks, plus 1.0 hour for blending, which is allowed even when no panel survives. Two panels give 4.0 hours, lower than the 8 billed, and the labor rate cap still applies. Paint and materials are paid at the lower of the billed amount and $40 times payable refinish hours, here $160. Had the result exceeded $450, it would be paid at $450 unless an itemized paint and materials invoice were on file. Neither refinish labor nor paint and materials is depreciated.